The lead engineer of a mobile app team notices that his developers put off security checks. Running them means stopping work and switching to another tool, and he would like the checks to happen where the code is being written.

The Endor Labs AI Plugins plugin, listed in the Claude plugin marketplace as the Endor Labs Agent Kit for Claude Code, is aimed at this. According to its listing, the plugin brings application security scanning directly into the development workflow. The listing names three activities that developers can carry out: they can scan for security risks, prioritize them, and fix them, across their software supply chain. It says they can do this without leaving their coding environment. The plugin gets there by automating the installation, authentication, and configuration of endorctl, the Endor Labs command-line tool.